A chess-coaching app lets Claude query an openings database in the middle of a lesson. Before sending the database answer back, the developer walks through Claude's reply with a home-made converter that copies the block types it recognizes and drops the others.

The Anthropic Java SDK makes the converter unnecessary. On the builder of the beta `MessageCreateParams` class, `addMessage(response)` takes the `BetaMessage` and puts the whole reply into the next request unchanged, including any thinking blocks. The tool results follow in one user message:

```java
createParamsBuilder
    .addMessage(response)
    .addUserMessageOfContentBlockParams(toolResults);

response = client.beta().messages().create(createParamsBuilder.build());
```

In this snippet, `createParamsBuilder` is the builder used for the first request, which the app sent to `Model.CLAUDE_OPUS_5_6`. `toolResults` is a `List<BetaContentBlockParam>` with one `tool_result` for each `tool_use` block in the reply. The same two calls repeat on every pass of the tool-use loop.